**`disableAllHooks: true` in the Agent SDK's `managedSettings`**

```json
{ "disableAllHooks": true }
```

Passed in the Agent SDK's `managedSettings` option, this key stops user, project and local hooks, along with hooks declared in agent frontmatter or in the SDK's `settings` option. Two kinds keep running: the application's SDK hook callbacks and an administrator's hooks from managed settings. The key requires Claude Code v2.1.309 or later, or TypeScript Agent SDK v0.3.309 or later. On machines with administrator-deployed managed settings, Claude Code can ignore it unless the administrator lets an embedding host add policy.